**Text landing three boxes too early**

On a gym's membership form, phone numbers keep ending up in the surname field. The developer's executor for Claude Opus 5.5 reads which key to press, presses it once and ignores the rest of the input. The call from the computer use toolset (`computer_toolset_20260801`, Claude API) actually asked for four presses of Tab:

```json
{
  "type": "tool_use",
  "id": "toolu_01Sb4g7TkY9wLu3pX6zM8eQc",
  "name": "key",
  "toolset_name": "computer",
  "input": { "text": "Tab", "repeat": 4 }
}
```

The `key` member presses a key or a `+`-joined combination given in `text`, and its optional `repeat` says how many times, from 1 to 100, with 1 as the default. A Python handler honors it like this, where `press_key` is the developer's own function:

```python
for _ in range(tool_input.get("repeat", 1)):
    press_key(tool_input["text"])
```